**Working with `defaultToAgentsView` turned on**

`defaultToAgentsView` is the Claude Code setting that makes a bare `claude` command open agent view, the research-preview screen for background sessions. Regular sessions stay available while it is on: give `claude` a prompt as an argument and it starts one.

```bash
claude "fix the login test"
```

Disabling the setting takes one command, which you can run either in a regular session or in a session you have attached to from agent view (attaching opens that session's full conversation):

```text
/config defaultToAgentsView=false
```